After the repricing calls have finished, an accounting lead about to close the month wants evidence from the ledger itself that the swaps clearing account is empty, not just the earlier projection. The tres-asc845-swap-reprice-skill in the TRES Finance plugin for Claude Code ends its workflow with that check. Step 7, Verify, has Claude re-query the subtransactions and re-aggregate them to confirm that the clearing account now nets to zero.

Netting to zero is the goal of the whole skill, which applies equal-value exchange under ASC 845 (Nonmonetary Transactions) by repricing inflow legs to match outflow legs. The preview step shows the residual that the plan should produce. The verification step fetches the subtransactions again after the mutations ran and adds them up afresh.